After an infrastructure change, a fitness-coaching app's engineer wants proof that the production Claude workspace still carries the caps that provisioning was meant to apply. Screenshots from the Console have served so far. Claude Platform's Rate Limits API lists a workspace's overrides from Python, with the workspace ID passed as the positional argument:

```python
import anthropic

client = anthropic.Anthropic()

rate_limits = client.organization.workspaces.rate_limits.list(
    "wrkspc_01JwQvzr7rXLA5AGx3HKfFUJ"
)

for entry in rate_limits:
    print(entry.group.type, entry.models)
    for limit in entry.limits:
        print(f"  {limit.type}: {limit.value}")
```

Iterating fetches further pages automatically. The credential matters: `ANTHROPIC_API_KEY` should hold an Admin API key here, and a key scoped to a single workspace doesn't work, even for that workspace. This default call prints overrides only; anything missing is inherited from the organization.